A researcher studies hundreds of downloaded projects and wants a Python script to describe each one. She has vetted none of them, and she doesn't want any project's startup commands to fire when her script visits it.

The Python Agent SDK handles this through `ClaudeAgentOptions`, where the option is spelled `setting_sources`:

```python
import asyncio

from claude_agent_sdk import ClaudeAgentOptions, query


async def main():
    async for message in query(
        prompt="What files are here?",
        options=ClaudeAgentOptions(
            cwd="/path/to/untrusted-project",
            setting_sources=["user"],
        ),
    ):
        print(message)


asyncio.run(main())
```

With `["user"]`, the session skips the directory's settings, hooks, and `.mcp.json` servers. Her own account's user-level hooks and MCP servers still run in that directory. Because Claude can still act there and be influenced by what the files say, she should add isolation technologies for these untrusted projects.